Send only the string `"claude-opus-5-6"` as an agent's model in the Claude Managed Agents beta, and a fuller object comes back with the omitted settings defaulted:

```json
{"id": "claude-opus-5-6", "effort": {"type": "medium"}, "speed": "standard"}
```

Alongside your echoed settings appear fields that you never sent: an `id` like `agent_01HqR2k7vXbZ9mNpL3wYcT8f`, a `type` of `"agent"`, a `version`, and the timestamps `created_at`, `updated_at` and `archived_at`. All of this is in the response to creating an agent.